Claude Managed Agents runs the harness that calls Claude separately from the sandbox where code executes, and Anthropic names three consequences. Claude can start reasoning before any container exists. The sandbox stays far away from the user's credentials. A whole run can be reconstructed at any point from its session, the append-only log of every model call, tool call and result.